Two failures tied to async tools look, by error type, like any other failed model request in Claude Managed Agents (beta, header `managed-agents-2026-04-01`). In one, the workspace doesn't allow the session's inference geography. In the other, the Messages API refuses async tools for the organization or for the thread's model. Both are reported on the session's stream as `model_request_failed_error`, so the type alone doesn't prove that async tools are responsible.